# Filtering and highlighting in the Claude Code command menu

Claude Code is controlled from inside a session by commands that begin with a slash. Typing `/` opens the command menu, a list of the commands available to you. Each letter you add after the slash narrows that list, because Claude Code filters the menu while you type.

Being listed and being highlighted are separate things. The highlight marks the suggestion that runs when you press `Enter`, and Claude Code applies it to the top suggestion only when your letters form a real match. In Claude Code v2.1.236 or later, a match has these properties:

- The letters after the `/` correspond to a command's name or to one of its aliases. An alias is an alternative name for the same command.
- The match begins either at the start of the name or at a word within it.
- The separators `:`, `_`, and `-` are ignored in the comparison.

Two cases illustrate the rules. Someone who types `/adddir` has left the hyphen out of `/add-dir`, yet `/add-dir` is highlighted, since the hyphen plays no part in matching. Someone who types `/new` sees `/clear` highlighted, although the two words share no beginning. The reason is that `/new` is an alias of `/clear`, and aliases count for highlighting just as names do. In either case, pressing `Enter` runs the highlighted command: `/add-dir` in the first and `/clear` in the second.

Both examples depend on the version, as these highlighting rules require Claude Code v2.1.236 or later. The `/status` command shows which version is running.